**Q: I run HR for a small team and I'm still learning what these connectors do. I assumed the Zoho People one for Claude only looks after employee records, like a staff directory. Have I got that right?**

No, its scope is wider than that. According to its Claude Marketplace listing, the Zoho People MCP connector can manage employee records, attendance, leave, timesheets and HR-related information. Employee records are only the first item on that list. The connector is the piece that lets an AI assistant such as Claude interact with employee and HR data in Zoho People through natural language, so a request about attendance, about leave or about timesheets falls within the areas that the listing names, just as a request about an employee's record does.